**Directory traversal risk in memory tool handlers**

Directory traversal is a security risk for any application implementing Claude's memory tool, because the application itself executes the file operations Claude requests. The path `/memories/../../secrets.env` illustrates it: the string starts with `/memories`, yet it can reach a file outside that directory. Your implementation must validate every path in every command. One safeguard within that validation is to resolve the path to its canonical form and verify that the result is still inside the memory directory.